A recipe-planning startup's designer, Tomás, handed over a mockup with six text sizes, plus light, medium, semibold, and black weights. When the team rendered it as a card inside a Claude chat, nobody could tell which line mattered most.

The card is an MCP App, meaning an interactive interface that appears in Claude's conversation. The MCP App design guidelines for Claude limit typography to a size scale of three levels: heading, body, and caption. They allow two weights, regular and emphasized. The purpose is clear hierarchy without visual noise.

Tomás remaps the mockup accordingly. The recipe name becomes a heading, ingredients and steps become body text, and the cooking time becomes a caption. Where a quantity needs to stand out, he uses the emphasized weight at body size and adds no fourth size or third weight.